**Q: My Claude Code mod works fine in a local Desktop session, but does nothing once I connect over SSH or open a WSL session. Did I break the install?**

The install is probably fine, because those two session types in the Claude Desktop app are exceptions. A mod is delivered as a plugin, and plugins aren't available in the Desktop app's WSL sessions, so the mod's hooks (its event handlers) don't run there and nothing it draws appears.

An SSH session has a different cause. If the mod is installed only on your computer, Desktop doesn't copy its hooks to the remote machine, so they don't run and you see no drawings. In the Code tab outside WSL and SSH sessions, the hooks run and the drawings show, apart from terminal-only elements.